# Code Review: A Custom Tool Runner Before Reconnect Support

A pull request adds reconnect logic to a C# client for Claude Managed Agents (beta). Custom tools are tools that the client executes itself, returning a result event to the session. The runner was left unchanged. Here `RunCustomTool` is the team's own function, and `Send` posts one event to the session.

```csharp
Task Run(BetaManagedAgentsAgentCustomToolUseEvent call)
{
    string text = RunCustomTool(call.Name, call.Input);
    return Send(new BetaManagedAgentsUserCustomToolResultEventParams
    {
        CustomToolUseID = call.ID,
        Content = [new BetaManagedAgentsTextBlock { Text = text }],
    });
}
```

**Blocking: this can execute a call twice.** After a reconnect, the client scans the full history and answers whatever is still waiting. Suppose `RunCustomTool` completed but `Send` failed. The history holds no result for that call, so it looks the same as one that never began, and the new code would run it again. A call must never be started a second time.

**Requested change.** Have `Run` record `call.ID` before invoking the tool, and record the output before sending it. Both records belong in storage that outlives the client process; an in-memory dictionary does not qualify. When a waiting call's ID is already stored, skip execution. Resend the saved output, or send an error result (`IsError = true`) whose text says that the outcome is unknown. Merge this ahead of the reconnect code.

**Also needed: deduplication.** Once the waiting calls are answered and the client reads the new stream, it has to skip event IDs that it handled earlier.

**Non-blocking.** The event loop awaits `Run` inline, which means that it answers calls one by one. If any of these tools is slow, move it into a separate task, and do the same for approvals that take time, so that reading continues.